How soon does caching tool definitions on Claude Platform pay back? The answer is the second request that hits the cache. The amount being recovered is an extra 25 percent over base input pricing, charged when the definitions are stored in the cache. That charge is the cache write markup of prompt caching, the feature that lowers the cost of repeated tokens on subsequent requests.